# Four wrong assumptions about plugin versions in the Claude Enterprise Plugins API

The Plugins API serves Claude Enterprise organizations through an Enterprise Admin API key. Claude Console organizations and organizations with HIPAA readiness enabled cannot use it. These four beliefs cause trouble in release scripts.

**"I can patch the version I just uploaded."** A plugin version is a frozen snapshot of the plugin's files from a single upload. It comes back with `"type": "plugin_version"`, an `id` that starts with `pluginver_`, and a `plugin_id` pointing at its parent plugin. Corrected files arrive as another upload, which produces another version.

**"Uploading is the same as releasing."** That fails for a pinned plugin, meaning one whose served version (the version members get) has been fixed to a chosen version. An upload to a pinned plugin is stored, and members are not served it until someone selects it as the served version.

**"My plugin is unpinned, so a success response proves members have the build."** It usually works out that way, but an upload to an unpinned plugin is rarely stored without being served, which can happen while a version saved in claude.ai is waiting for its scan. Read the plugin and check whether `served_version_id` equals the `id` the upload returned. You can then set `served_version_id` to your version, but that pins the plugin, and a pin cannot be removed through the API or in claude.ai.

**"A server error means nothing was saved."** A `503` with `registration_pending` says the version was stored and its registration did not finish. Any other `5xx` leaves open the possibility that it was stored. Working out which happened requires the plugin's `latest_version_id` from before the request, so note that value ahead of every upload.